**Async tools: answer each call without waiting for more**

Async tools in Claude Managed Agents (beta) let an agent keep working while its tool calls run, but the server can hold back a call until the client has answered others. A client should therefore answer each call without waiting for further calls to arrive. Coverage matters too: the client has to handle every custom tool that the agent has, and every call that can need confirmation.